A CNC programmer reviews a quote for a new part and notices that every operation sits at the lowest level of trust, although the model is confirmed. She asks what is missing.

The `quote-build` skill in Anthropic's Claude for Manufacturing plugin needs the plant's cutting data. It reads a `Cutting data` table, with columns Material, Tool class, SFM, Chip load ipt and Basis, under `### Machining data` in the `## Plant context` block. A single line there works as an alternative:

```
Fusion tool library: <name>
```

The skill has two ways of deriving hours from geometry, and both suffer when neither input exists. The CAM path, which uses Fusion, runs on library feeds, so every operation is marked `fusion_default` and sits at rung 4, the bottom of the four-rung hours ladder. The feature path cannot compute a cut time.